**Q: A colleague told me that Gainsight (CS) for Claude is meant for longer automated processes such as renewal playbooks, and not only one-off lookups. Is she right?**

She is right about what the Claude marketplace listing claims. The Gainsight (CS) listing says it powers autonomous, multi-step workflows, and it gives four use cases: risk escalation, renewal playbooks, QBR prep and expansion plays. Renewal playbooks are therefore one of the named examples. The listing presents these workflows alongside two other capabilities, natural-language queries on Gainsight CS data and write-back to Gainsight.